When a Claude Code plugin task needs several Model Context Protocol (MCP) tool calls in a row, the work can be arranged in five stages: collect everything that is required, check the data for completeness, run the chain of calls, confirm that every step succeeded, and give the user a summary. These stages carry the labels Setup, Validate, Execute, Verify and Report. In the plugin-dev toolkit's mcp-integration guide (tool-usage.md, in the anthropics/claude-plugins-official repository), this five-step arrangement is called the "Multi-Step Workflow" pattern.